**ID tokens from Claude sign-in last 10 minutes. How does a nightly job get a current one without the user present?**

Use a refresh token. With signing in with Claude (a Beta Service), the token response has `refresh_token` only if the sign-in included the `offline_access` scope, which needs **Offline access** turned on in the app's **Permissions** tab. Alongside it comes `refresh_token_expires_in`, the seconds until it expires, and that field is absent when no refresh token is issued. When the job needs a current ID token, for instance to confirm that the person's access hasn't ended, it sends a token request with `grant_type` set to `refresh_token` plus the stored `refresh_token`. Expect fewer claims in that ID token than at sign-in, and save the replacement refresh token from the response.